**My Go server already has an `http.HandlerFunc` for Claude Managed Agents webhooks. Is verifying the signature one step and decoding the event another?**

With the Anthropic Go SDK, both happen in a single call. `client.Beta.Webhooks.Unwrap` accepts the raw request body and the request's HTTP headers, checks the signature with `ANTHROPIC_WEBHOOK_SIGNING_KEY`, and hands back the parsed event. From there, `event.Data.Type` tells you what kind of event arrived, so a `switch` on it routes the work.

```go
rawBody, err := io.ReadAll(r.Body)
if err != nil {
    return
}
event, err := client.Beta.Webhooks.Unwrap(rawBody, r.Header)
if err != nil {
    return // don't act on this request
}
switch event.Data.Type {
// one case per event kind you handle
}
```

The method sits in the SDK's `Beta` namespace, and `r` here is the incoming `*http.Request`.